A data analyst is teaching herself Python and uses Claude Code to fix her scripts. The fixes work, but she finishes each session no wiser, so she has started pasting "and explain why" onto the end of every request.

Claude Code can be configured to explain and teach. The setting is the output style, and two styles are meant for this purpose: "Explanatory" and "Learning". Enabling either one has Claude explain the why behind its changes. To turn one on, she runs this command in her Claude Code session:

```
/config
```

There she enables the "Explanatory" or "Learning" output style. With that configured, Claude Code serves as a learning tool as well as a way to write code, and her repeated reminder is no longer what prompts the explanation.